**`ANTHROPIC_CUSTOM_HEADERS` and `CLAUDE_CODE_SKIP_BEDROCK_AUTH` with a matching base URL**

`ANTHROPIC_CUSTOM_HEADERS` and `CLAUDE_CODE_SKIP_BEDROCK_AUTH` can block the Enterprise Admin Console connection when they appear in a computer's Claude Code managed settings. The conflict arises when those managed settings also set the same address as the base URL on the console's **Connection** page. In that case, remove both variables from the managed settings, or the equivalent variable for a provider other than Bedrock. If they stay, Claude Code doesn't use the console's connection.